The Rootly MCP server lets AI agents both query and manage data in Rootly, an incident management platform, and it does this through the Rootly API. According to its Claude marketplace listing, the coverage includes incidents, alerts, on-call schedules and overrides, teams, services, workflows, retrospectives and reliability metrics. The listing applies both verbs, query and manage, to that whole set.